Rafael, a recruiter, invited Claude to his hiring channel in Slack and was surprised when it posted a message before anyone asked it anything. His colleague Mei, whose channel got Claude through an automated bot, saw no such message and suspects something is broken.

Both experiences are normal for Claude Tag, which is Claude working in a Slack workspace. When a person first invites Claude to a channel, it posts a short intro on its own: it reads the channel's history and suggests a few tasks it could pick up. The intro doesn't post in three cases: when a bot adds Claude, in org-shared channels, and in channels that already have memory. Mei's channel falls under the first case. To confirm Claude is running, she can send `@Claude what can you access from this channel?` and look for a reply.